**I figured prompt caching was organization-wide. Two of our services send Claude the same long system prompt from different workspaces, so one warms the cache for the other, correct?**

On the Claude API, no. Prompt caches are isolated by workspace, the unit that separates projects, environments or teams inside an organization. A cache built by requests in one workspace isn't shared with requests in another, even when both workspaces belong to the same organization and send identical prompts. Each of your two services works with its own workspace's cache.

Workspace isolation of prompt caches also applies on some cloud platforms. It isn't a rule for every one of them, so check the prompt caching behavior of the specific platform if you run Claude through a cloud provider.